**Q: We run rubric-graded loops in Claude Managed Agents via `user.define_outcome`. What happens to the evaluation if someone interrupts the session partway?**

With an outcome active, a `user.interrupt` does two things. It halts the agent and forces the session into `idle` as usual, and it also marks `span.outcome_evaluation_end.result: "interrupted"`. Check for that result value when you handle the evaluation's end.

The one case where this doesn't happen is a budget pause (`budget_reached`). A session paused at its budget accepts the interrupt but ignores it, so the outcome is not marked `"interrupted"`.